**Q: Does `--message` append or overwrite in `ant`? I've seen both claimed.**

Both claims are right, in different situations. Among flags, Anthropic's `ant` CLI appends: every repeated `--message`, `--tool` or `--event` adds one element to its array. Against a JSON or YAML body on stdin, it overwrites: any such flag replaces the matching array entirely.

In this beta command for creating an agent, the `tools` list in `agent.yaml` is discarded and the agent gets only `search_docs`:

```sh
ant beta:agents create \
  --tool '{type: custom, name: search_docs, description: Search the docs, input_schema: {type: object, properties: {query: {type: string}}}}' \
  < agent.yaml
```

To keep all the elements, list the complete array in one place, either in the stdin body or as repeated flags.